When a CI run breaks, a team may want a Claude Code session to start automatically with details of the failure. In GitHub Actions, storing a routine's fire URL and token as the secrets `ROUTINE_FIRE_URL` and `ROUTINE_FIRE_TOKEN` makes this possible:

```yaml
- if: failure()
  env:
    ROUTINE_FIRE_URL: ${{ secrets.ROUTINE_FIRE_URL }}
    ROUTINE_FIRE_TOKEN: ${{ secrets.ROUTINE_FIRE_TOKEN }}
  run: |
    curl -X POST "$ROUTINE_FIRE_URL" \
      -H "Authorization: Bearer $ROUTINE_FIRE_TOKEN" \
      -H "anthropic-version: 2026-10-21" \
      -H "Content-Type: application/json" \
      -d "{\"text\": \"CI failed: $GITHUB_WORKFLOW run $GITHUB_RUN_ID on $GITHUB_REF\"}"
```

The `if: failure()` condition ties the step to failures, and the request goes to Claude Code's experimental routine fire endpoint, which runs the saved routine.